**Q: We run GitHub Enterprise Server and want Claude Desktop to read repos but not write. Is there a managed connector, or do we build our own?**

A built-in one exists. Claude Desktop v1.25927.0 (2026-08-04) added a `github` server to the `managedMcpServers` key. Set `server` to `github` in the entry, and supply the client ID of your own GitHub OAuth app, which must have the device flow enabled.

The same release added three subfields:

- `host` points the connector at a GitHub Enterprise Server instance.
- `toolsets` chooses which toolsets load.
- `readOnly` offers read tools only.

For your setup, use `host` for your instance and `readOnly` to limit the connector to read tools.